`amount` is the required argument of the `anthropic_beta_spend_limit` resource in the Anthropic Terraform provider that sets the size of the spend cap. It is a String containing a non-negative integer decimal, expressed in the minor unit of the organization's billing currency. For USD the minor unit is cents, so "50000" means $500.00. The read-only `currency` attribute reports the ISO 4217 code of the billing currency, which is the unit for `amount`.

```terraform
amount = "50000"
```